**Runaway sessions versus idle conversations**

Two different problems can tie up slots on a Claude Code self-hosted runner (public beta for Team and Enterprise plans), and each has its own flag. Conversations that go idle should be freed with `--release-idle-session-min`. A runaway session needs a backstop, set higher than the longest session you expect. If 8 hours clears that mark, the value is 480 minutes, passed to the runner as `--kill-session-after-min 480`.